**Q: Our list is fairly small, and every time we test two emails someone declares a winner because opens moved a little. Does the Mailchimp Skills – Automations.app plugin have anything to keep us honest?**

The skill for that job is `mailchimp-ab-testing`, one of the 12 skills in the Mailchimp Skills – Automations.app plugin in the Claude marketplace. It covers both ends of an experiment. First it designs a Mailchimp email test, which can be an A/B test or a multivariate one. Afterward it interprets the result, and its listing says it does so "without overreacting to noisy opens or small samples." Those two cautions match your situation: a small list and open counts that shift a little.